A freelance web developer, new to AI coding tools in autumn 2025, notices that the assistant prints a file's contents without asking but stops for approval before changing a single line. He wonders why some actions pass silently and others don't. Anthropic's article of October 8, 2025, "Beyond permission prompts: making Claude Code more secure and autonomous", described how Claude Code worked at the time: it ran on a permission-based model. By default it was read-only, meaning it asked permission before making modifications or running commands. The exception came from static analysis, which Anthropic used to auto-allow safe commands such as `echo` or `cat`. Most operations still needed explicit approval, which explains why reading a file went through while editing one did not.